**I've had Claude Code build half a feature on the wrong design, and redoing it burned a lot of tokens. How do I avoid that on big tasks?**

Begin complex tasks in plan mode, before any implementation starts. In plan mode, Claude explores the codebase and then proposes an approach for you to approve.

That approval step is where the saving comes from. If the initial direction is wrong, you find out while it's still a proposal, which prevents the expensive re-work of undoing an implementation and building it again. The habit is intended for longer or more complex work, where going down the wrong path wastes tokens.